The "Share project" button, to the right of the project name, shares a classic Claude project with other users in the organization on Team and Enterprise plans. Members are added individually by name or email address, or in bulk by pasting a list of email addresses. After choosing a permission level for each member, the user clicks "Share" to send invitations. Sharing is not available if an admin has turned off project sharing, and the new version of projects (beta) can't be shared.